Whenever Claude Fable 5 blocks a message in her company's research assistant, Mei shows users an apology and asks them to rephrase. Complaints are piling up, and she wants blocked questions to go to another model instead.

That arrangement is called fallback, and API customers on Claude Fable 5 (`claude-fable-5`) should configure it to Opus 4.8 (`claude-opus-4-8`). There are two ways to do so:

1. **Server-side fallback**, the recommended option. It is built into the Messages API, which retries a blocked turn on Opus 4.8 by itself. It is available on the native Claude API and on Claude Platform on AWS, and it uses the beta header `server-side-fallback-2026-06-01`.
2. **Client-side fallback**, in which the application handles the retry with logic built on the Anthropic SDK helpers.

Mei calls the native Claude API directly, so the server-side route is open to her and is the one to choose.